**Model-fallback retraction in Claude Agent SDK structured outputs**

A model fallback can retract a structured output that was already completed, in the middle of the message stream, during a Claude Agent SDK run that requested schema-validated JSON. If a retry does not replace the retracted output, the run finishes with the result subtype `error_max_structured_output_retries`. That is the same error reported when validation attempts run out, so this subtype can appear even though no validation failure occurred. The `errors` list on the error result message distinguishes the two causes, in both the TypeScript and Python SDKs.